**Someone on my team claims memory stores are unavailable on Claude Platform on AWS, full stop. True?**

That claim is too broad. On Claude Platform on AWS, a Managed Agents session running in a cloud environment attaches memory stores as usual. The limitation applies only to sessions on self-hosted environments, which cannot attach them.

The failure shows up early. A self-hosted session that asks for a memory store is rejected at session create, so you learn about it before the session runs and not partway through the work. If your teammate saw that rejection, check which kind of environment the session pointed at. An agent that depends on a memory store should run in a cloud environment on this platform.